**Q: If I set a plugin to "Installed by default" in our Claude org, that forces everyone to keep it, right?**

No, members can turn that one off. Each plugin in an organization marketplace on Claude Team and Enterprise plans gets one of four installation preferences:

- **Installed by default:** pre-installed for all members, who may turn it off.
- **Available to install:** shown on the Discover tab for members to add themselves.
- **Not available:** fully hidden, which helps when staging or deprecating a plugin.
- **Required:** pre-installed for all members, with no way to remove it.

"Required" is the setting you want. Review the plugin's hooks first: for members signed in to Claude Code with their Claude account, it installs there too, its hooks, sub-agents, and MCP servers run on their computer, and it can't be disabled.